Two autonomous agents rewrote different chapters of a technical manual, and the editor discovers that one renamed a product component while the other kept the old name. A third agent is still running long after the rest finished. Both problems appear in Anthropic's April 2026 article on multi-agent coordination as weaknesses of the agent teams pattern, in which a coordinator spawns independent workers called teammates. Independence is the critical requirement. An orchestrator can mediate between its subagents and route information, but teammates operate autonomously and can't easily share intermediate findings. If one teammate's work affects another's, neither is aware, and their outputs may conflict. Completion detection is also harder: the coordinator must handle partial completion, where one teammate finishes in two minutes and another takes twenty.